The `App` class from the `@modelcontextprotocol/ext-apps` package is a convenience wrapper for building MCP Apps, the interactive HTML interfaces that Model Context Protocol (MCP) servers return to a chat. It is not a requirement. MCP Apps talk to their host application over a postMessage protocol, and a developer can implement that protocol directly in order to avoid dependencies or gain tighter control.